**Token counts on Claude API spans**

API spans, the OpenTelemetry spans that the Claude API itself emits, report token counts for a Messages API request that can include tokens that aren't billed. A refusal before any output is one case: in some categories it isn't billed, yet its span still has its tokens. These spans also keep their counts when the application cancels the request.